A systems administrator sees a message at the end of a fix run saying a directory could not be deleted. She has two questions: did the run fail, and could the cleanup delete something it should not? The Claude Security plugin for Claude Code answers no to the first and limits the second by design.

Its script `patch_artifacts.py` cleans up the patch working ground, meaning the `scratch-F<n>` workspaces, the `patch-<ts>` directory, and `.claude-security-run/` when nothing else remains in it. Each removal is fenced to that exact layout. A path that cannot be removed produces a printed warning and never a failed run. Cleanup is the script's final step, so her patches, notes and index are in `<report dir>/patches/` as usual.